`max_tokens` ends a Claude Messages API stream with a stop reason when the limit is reached on a request that enables Resumable Messages, a beta feature. What to do next is decided by the `message_delta` event, which carries the stop reason near the end of the stream. If that event has a resumption token, the stream can be resumed. This step applies only when the request has enabled Resumable Messages.